**Confirming that Claude Code lists the scvi-tools skill**

After placing the scVI-Tools skill bundle, a bioinformatics skill for single-cell analysis, at `~/.claude/skills/scvi-tools/SKILL.md`, a user will want to confirm the installation. The check has two parts: launch Claude Code, then see whether `scvi-tools` appears among the listed skills. The command that the user runs for this check is:

```
/skills
```